**How Claude Tag treats `.mcp.json`**

An `.mcp.json` file points Claude at an MCP server's URL, and Claude Tag loads it only when it is part of an attached plugin. A copy of the file that is checked into a repository Claude clones is not loaded. To declare a server through this file, an admin attaches a plugin containing it, from the organization's library or skills repository, wherever the server should be available.